An advisor serves two unrelated families who share a surname, and she asks for a brief on "the Harringtons'" private investments. Who decides which family is meant? In the alts-brief skill of Anthropic's Claude for Financial Advisors plugin, the `claude-for-financial-advisors:source-extract` subagent, which reads one platform and returns a filled schema block, never resolves a household's identity. When a read finds several candidates or a different household, it returns `IDENTITY MISMATCH` with what it saw. The main Claude session then shows the advisor the candidates, confirms the right one, and re-dispatches the read. The skill puts it as "Identity stays with you," addressed to that main session. It follows the plugin's rule of never proceeding on a name match alone.